Mid-conversation system messages, which are `role: "system"` entries added partway through the `messages` array, are eligible for zero data retention (ZDR) on Claude Platform. Restrictions apply to Covered Models. The feature is a request-shape capability of the Messages API: the system messages flow through the standard inference path, and nothing is stored server-side after the response.